**After the hackathon, something is still there**

Organizers of a weekend coding event gave their mentor agent a place to keep notes on each team's project. One organizer archived it on Sunday night. On Monday, `terraform destroy` finished without errors, but it didn't remove the notes.

Those notes are documents in a Managed Agents memory store (`anthropic_beta_memory_store`). The Anthropic Terraform provider stops managing a memory store once someone archives it. `terraform destroy` then succeeds but leaves the store in place, along with any documents still in it.

The cleanup happens through the API instead of Terraform:

1. List memory stores with `include_archived` to find the archived store's ID.
2. Delete the store through the API, using that ID.